"What is still our job?" asks the lead of a team whose TypeScript container-tracking agent on `claude-opus-5-5` now lets the SDK manage its server-stored conversations.

The SDK thread helper creates and continues message threads (beta, header `message-threads-2026-08-12`), which send only new messages each turn. Five situations remain with the application:

- **Moving to a fallback model.** With server-side fallback on the Claude API, start a new thread from `thread.params` with that `model` and no `fallbacks`.
- **Retrying a dropped stream.** The helper never retries; call `send()` with no messages.
- **Sending only a compaction summary.** Start a new thread whose `messages` is an `assistant` message holding only the compaction block, once its `content` is confirmed not `null`.
- **Two errors.** `thread_fingerprint_mismatch` and, by default, `thread_unsupported_request` reach the application's code.
- **Early failures.** If a call fails before a response starts, send its messages again.